**The `message_batch_id` path parameter**

`message_batch_id` is the single path parameter of the Retrieve a Message Batch endpoint in the Claude API. Its type is string, and its value is the ID of the Message Batch to retrieve. It fills the placeholder in `GET /v1/messages/batches/{message_batch_id}`, so a request for the batch `msgbatch_013Zva2CMHLNnXjNJJKqJ2EF` looks like this:

```
GET /v1/messages/batches/msgbatch_013Zva2CMHLNnXjNJJKqJ2EF
```